**Plugin components by surface: chat, Cowork, Claude Code**

A Claude plugin is a package with several kinds of parts, and the parts do not all run in the same places. Skills and commands bundled in the plugin work in chat, in Claude Cowork, and in Claude Code. Hooks and sub-agents are narrower: they run in Cowork and Claude Code only. In chat, a plugin's hooks and sub-agents do not run, and they appear grayed out.